Priya leads platform engineering at a logistics company where several hundred developers now use an AI coding tool every day. Her director has started asking two things she cannot yet answer well: how much the tool is costing, and whether the company is getting enough back.

Those are the two questions behind "How to control costs and show ROI for Claude Code on Google Cloud", an on-demand technical webinar on claude.com. It is aimed at teams running Claude Code at scale, and its premise is that such teams eventually get the same pair of questions: "What is this costing us, and are the results worth the investment?" ROI means return on investment, the second of those questions. The webinar says it shows how to answer both. Because it is offered on demand, Priya can find it among the webinars on claude.com.